The shared `voice-profile.md` in Anthropic's Small Business plugin, which stores the owner's writing voice, is read by eleven skills:

- `outreach-composer`: prospect outreach and follow-up sequences
- `speed-to-lead`: instant replies to inbound inquiries
- `invoice-chase`: overdue-invoice reminders
- `review-reputation`: public review responses and win-back offers
- `inbox-manager`: email replies and drafts
- `social-content-engine`: post captions and copy
- `ticket-deflector`: customer service replies
- `hiring-screener`: candidate responses and rejections
- `grant-rfp-writer`: cover letters and application prose
- `inventory-planner`: vendor emails and PO cover notes
- `lead-triage`: follow-up drafts